**Design note: keys and secrets during an upgrade of self-hosted Claude Managed Agents**

Several kinds of key material come up while upgrading self-hosted Claude Managed Agents on Kubernetes or Docker Compose, and each has its own moment in the procedure.

**The backup key pair.** Database backups are encrypted with the `age` tool, using two files. `cma-backup.agepub` is the public key. The backup command loads it with `age -r "$(cat cma-backup.agepub)"`, so it lives in the current directory. `cma-backup.agekey` is the private key. It is stored away from the backups themselves, and losing it makes them impossible to restore.

**The backup file.** `age` replaces a file that already has the output name, so each backup gets a name not yet in use. A run that shows any error produces nothing usable. The upgrade pauses until the cause is fixed and a new backup is made. Testing that the backup loads is an optional extra check.

**The signing key.** This step is conditional. If the deployment's encryption key was at any time rotated because it might have leaked, the signing key is replaced too. The replacement happens once the backup is done and before the new release is started.

**Exposed secrets.** Changes that had to wait for the upgrade, such as replacing exposed secrets, come last. The operator first starts a session on the new release and asks the agent to run a command. Success means clients can send messages again and the deferred changes can be completed. Failure leads to troubleshooting and, if the cause can't be fixed, to a rollback.